**`has_more` versus `next_page`: what does each one do?**

*Honestly these two look redundant to me. I'm looping over the RBAC Groups in our Claude Enterprise tenant and can't tell which field I'm supposed to use for what.*

They answer different questions. In the response from List RBAC Groups (`GET /v1/organizations/rbac_groups`, a beta Claude API endpoint limited to Claude Enterprise organizations), `has_more` is a boolean telling you whether further results exist in the page direction you requested. `next_page`, which is a string or null, is the token that retrieves them: you send it as the `page` query parameter in the subsequent request.

So a loop uses both. Process the groups in `data`, check `has_more`, and when it is `true`, call the endpoint again with `page` set to the `next_page` value you just received.